The Forecasts tag of the Zoom Workforce Management API contains two endpoints, both using GET, as listed in the Zoom plugin's reference in Anthropic's `knowledge-work-plugins` repository. The first lists forecasts and has the operation ID `Listforecasts`. The second gets a forecast for a scheduling group, takes two path parameters, `forecastId` and `schedulingGroupId`, and has the operation ID `Getforecastofschedulinggroup`.

```
GET /workforce-management/forecasts
GET /workforce-management/forecasts/{forecastId}/scheduling-groups/{schedulingGroupId}
```